While reviewing a colleague's pull request to Anthropic's Rust client library, a maintainer notices that the doc comments use "reply" and "response" interchangeably, and say that the server "refused" a malformed request. She wants a reference to cite.

The CLAUDE.md of anthropics/anthropic-sdk-rust sets the principle of one word for one thing. A *response* answers an HTTP request, and a *reply* is the model's message. A *call* covers all its *attempts*. A field is *missing* or *has the wrong type*. The API *rejects* a request, whereas a *refusal* comes from the model. The file also asks contributors to write *directory*, *symlink*, *platform*, *supports* and *queued*.

Her review comment can therefore ask for "rejected" where the API turned the request down, and for "reply" only where the model's message is meant.